A Claude Code session begun on Claude Sonnet 4.6 may not have changed models by itself after December 17, 2026, when Sonnet 4.6 was removed from the model list on the Pro, Max, and Ultra plans. Users on those plans shouldn't assume the switch happened. The fix is manual: enter the following command in the session, then pick Claude Sonnet 5.5, Anthropic's recommended replacement.

```
/model
```